Error `-32602` is also the duplicate-call response for a Claude connector's upload tool that is unsafe to run twice. An upload under the experimental `io.modelcontextprotocol/files` MCP extension takes two calls, and the tool runs on the second. If a second call that already succeeded is repeated, the server answers `-32602`. If two copies of a second call arrive simultaneously, the server runs the tool for one of them and gives the other `-32602` or `isError: true`.